**I set the permission policy to "auto" on my Managed Agents agent, assuming that means every tool call gets approved automatically. Am I right?**

That reading is wrong. In Claude Managed Agents (beta `managed-agents-2026-04-01`), a tool call under the `auto` permission policy can pause and wait for your approval, so your code has to be ready to answer it.

The policy is set on the agent toolset through `default_config`, inside the `tools` array of `POST /v1/agents`:

```json
{
  "type": "agent_toolset_20260401",
  "default_config": { "permission_policy": { "type": "auto" } },
  "configs": [
    { "name": "web_fetch", "enabled": false },
    { "name": "web_search", "enabled": false }
  ]
}
```

A paused call is answered with `allow` or `deny`. If nobody is watching the run, send `deny`, and never write a handler that returns `allow` for every pause.